# Maintainer's advisory: spelling differs between Go SDK v2 versions

This advisory is for teams whose services run on different v2 versions of the Claude API Go SDK (v2 uses API version 2026-10-21). Six field names on beta unions carry a stray `s` in older v2 versions, and the latest version removes it. A snippet copied from one service may therefore fail to compile in another, with Go calling the name `undefined` or an `unknown field`. The fix is to switch to the other spelling.

| Older v2 versions | Latest version | Constructor in v2 |
| --- | --- | --- |
| `OfBetaManagedAgentsAgents` | `OfBetaManagedAgentsAgent` | Renamed to match |
| `OfBetaManagedAgentsAdvisors` | `OfBetaManagedAgentsAdvisor` | Renamed to match |
| `OfBetaManagedAgentsMultiagentSelfs` | `OfBetaManagedAgentsMultiagentSelf` | None |
| `OfBetaManagedAgentsAgentWithOverridess` | `OfBetaManagedAgentsAgentWithOverrides` | None |
| `OfBetaManagedAgentsModelConfigsEffortBetaManagedAgentsEffortLevel` | `OfBetaManagedAgentsModelConfigEffortBetaManagedAgentsEffortLevel` | None |
| `OfContainers` (beta unions) | `OfContainer` | None |

In the fifth row the `s` sits in the middle of the name, after `ModelConfig`. The last row has an exception: `MessageCreateParamsContainerUnion` still uses `OfContainers`, so a repository-wide rename of that word would break it.

The two renamed constructors are `BetaManagedAgentsMultiagentRosterEntryParamsOfBetaManagedAgentsAgents` and `BetaManagedAgentsMultiagentRosterEntryParamsOfBetaManagedAgentsAdvisors`, whose final `s` disappears in the latest version. They also have a new signature in v2. Required one-value fields became constants, so both constructors stop taking the `type_` argument and keep their other arguments. Three more constructors lose `type_` in the same way while keeping their names: `BetaManagedAgentsEventParamsOfUserToolConfirmation`, `BetaManagedAgentsEventParamsOfUserDefineOutcome` and `BetaManagedAgentsDeploymentInitialEventParamsOfUserDefineOutcome`.